**What does "share" mean next to each kept change in a Claude API latency search report? Is it a percentage of the speedup?**

It isn't a slice of a pie. A kept change's share is what happens to the result when that one change is removed and everything else stays on. It has three parts, all measured on the eval: how the seconds move, how quality moves, and how cost per task moves.

Expect the figures not to total neatly. Changes interact, so a result that carries caching, a different model and a different effort level can have three shares that don't add up to its whole gain over the baseline, your current setup.